**A Xero month-end close in sequence**

This outline follows part of the month-end-prep skill from Anthropic's Small Business plugin as it runs on a Xero ledger.

**Before the first live close.** The tool names in the skill's Xero reference come from the Xero connector's published surface. Each one should be confirmed against the connected server.

**Profit and loss.** `get_profit_and_loss` is pulled for the first through the last day of the target month. The basis is accrual unless the owner runs cash. Total revenue, gross profit, net income and total operating expenses are carried forward.

**Step 2.** Claude counts and totals the bank lines that have not been reconciled, in this form:

```
Unreconciled bank lines:   14 lines, AUD 6,240 across 2 accounts
```

The lines are listed so that the owner can reconcile them in Xero before the close moves on. An unreconciled line is not presented as an error. It may be waiting on a payout split or on a supplier bill that has not been entered, so Claude names it, counts it and lets the owner decide.

**Step 3.** Because Xero customers commonly get Square, Stripe and PayPal payouts through a bank feed, a payout is already a bank line, and matching is what needs checking. Unreconciled lines whose payee or reference names Square, Stripe, PayPal or Shopify Payments are grouped by processor as action items.

**Step 4.** Bills and invoices are screened for duplicates. A pair is suspected only if it shares a `contact.name`, has the same `total` within 0.01 in the business currency, is dated within 5 calendar days, and is either both unpaid (`AUTHORISED`) or one unpaid and one paid within the window. Weekly recurring bills from one supplier are the usual false positive.

**Step 6.** The summary block's "Needs attention" row carries the unreconciled count from Step 2.